Every time a user asks a second question, Noor's help-desk script pastes the entire earlier exchange into the new prompt, because she assumes the hosted agent forgets between requests.

That workaround is unnecessary with the hybrid server in the Claude Cookbook's "Hosting your agent" notebook, which hosts a Python Claude Agent SDK research agent. A session is one conversation, with its prompt history, tool calls and results written to disk. POSTing a follow-up to the same `/sessions/{session_id}/messages` path makes the server resume that session, so the agent remembers the earlier turns:

```bash
curl -N -s -X POST http://localhost:8000/sessions/demo-1/messages \
-H 'Content-Type: application/json' \
-d '{"prompt":"Tell me more about the second one."}'
```

In the sample run on `claude-sonnet-4-6`, the first `demo-1` request asked for three AI agent trends, and this follow-up expanded on the second one. The ephemeral `docker run` mode can't do this, since each run starts a fresh session.